Prompts, tools and skills are enough to steer an agent onto the right path, provided the team already knows what that path is, such as querying one source, then other sources, then reading code in particular repos. Ramp CTO Rahul Sengottuvelu made this claim to Boris Cherny on Office Hours, calling the intended path the correct trace. For cases that still fail, his advice rested on what he described as an exponential increase in model capabilities: trust that the agent will get there, ship the thing, and wait.